**Collecting a team's chats without copy and paste**

The founder of a small marketing agency wants a record of how a copywriter developed a campaign with Claude. Her workaround so far has been asking him to paste each chat into a shared document and forward the files he uploaded.

The agency is on the Team plan, and the founder is its Primary Owner, the person designated to manage members' Work accounts and their data. On Claude for Work (Team or Enterprise plans), the Primary Owner can request access to a member's user data through data exports. An export may contain the member's conversations with Claude, uploaded files and usage patterns.

The copywriter should understand the same point from his side: what he types or uploads in his Claude for Work account may appear in an export that the Primary Owner requests.